Connectors for Claude in a sales setup are added in a recommended order: calendar and email first, then the CRM. A connector is what gives Claude access to a tool the team already uses. For teams on Outlook, the connector to add for both email and calendar is Microsoft 365. Users can also browse the full set of sales connectors.